**Confirming before a profile edit is written**

Before a new value reaches the config of Anthropic's Employment Counsel plugin, the user should have seen the existing value, supplied the replacement, heard what will change downstream, and confirmed. Writing to the config comes last. Edits are handled singly, without walking back through the full setup interview. These instructions to Claude come from the `customize` skill of the employment-legal plugin, kept in the GitHub repository anthropics/claude-for-legal and invoked as `/employment-legal:customize`.